**Q: Once I've told Claude how my team works, what actually happens in Fibery? I'd like to know if I can adjust things afterwards.**

According to the Fibery plugin's listing in the Claude marketplace, Claude first asks what it needs to know about your process. It then sets up the databases, workflows, views and automations in your Fibery workspace, and includes sample data so you can try the setup out. Adjustments are made by asking: the listing's examples are a priority field and a board grouped by stage. When you are happy with what was built, you can save the result as a recipe for the next team to use.